A real-estate marketplace prototyped its listing summaries on `claude-opus-5-6`. The feature is now live and processes a large stream of new listings all day, so the per-token price has started to matter to the team.

For high-volume production workloads on the Claude API, the model to choose is Claude Sonnet, ID `claude-sonnet-5-6`. It costs $2.00 per 1M input tokens and $10.00 per 1M output tokens. Those rates are half of the $4.00 and $20.00 charged for `claude-opus-5-6`, which remains the default for most tasks. As an example, 1M input tokens plus 1M output tokens cost $12.00 on `claude-sonnet-5-6` and $24.00 on `claude-opus-5-6`. The Python SDK call names the model like this:

```python
standard_response = client.messages.create(
    model="claude-sonnet-5-6",
    max_tokens=16000,
    messages=[{"role": "user", "content": "Summarize this document"}]
)
```